**Q: I started submitting my plugin to Anthropic's directory last week and never finished. Should I just start a fresh submission?**

No, pick up the one you already have. Your organization can have only one submission to Anthropic's directory for each combination of GitHub repository and folder, so a second submission for the same plugin folder isn't the way forward. Go to the developer portal at claude.ai/directory/manage, open **Submissions**, and open the existing plugin from there to continue it. The rule applies per repository and folder: if one repository holds several plugins in different folders, each folder needs its own submission, but your organization can't have two for any single folder.